To keep a neighborhood events agent off gossip sites, its developer plans to run it in a self-hosted environment and police traffic there. That plan would not touch its searches or page fetches.

In Claude Managed Agents (beta header `managed-agents-2026-04-01`), `web_search` and `web_fetch` execute on Anthropic's servers, outside the sandbox where the agent's environment lives. A self-hosted environment therefore does not limit the sites they reach, and neither does a cloud environment with `unrestricted` networking. The exception is a cloud environment with `limited` networking, whose `allowed_hosts` list is applied to both tools.

For this agent, the fitting control is a per-tool list in the agent toolset's `configs`:

```python
{"name": "web_search", "blocked_domains": ["ads.example.com"]}
```

Swap in the unwanted hosts and give `web_fetch` its own list. Under `limited` networking, such lists narrow the tools beyond `allowed_hosts`.